Gareth administers developer tools for a manufacturer that hosts its code on GitLab. The Claude Code example he found points to a GitHub repository, and he worries that he must mirror the company's plugin catalog to GitHub before anyone can use it.

No mirror is needed. In Claude Code, a catalog of plugins is a marketplace, and its entry under `extraKnownMarketplaces` has a `source` object whose `source` field names the type. `github` is only one of several types:

- `github` takes a `repo`, as in `{ "source": "github", "repo": "your-org/your-marketplace" }`.
- `git` takes a `url`, for GitLab or an internal host.
- `url` takes the address of a hosted `marketplace.json`.

Gareth picks the `git` type and supplies his GitLab repository's address in `url`. Had his team published only a `marketplace.json` file on a web server, the `url` type would be the match.